# Postmortem: a clear that fixed nothing

**Summary.** In this illustrative case, a member lost a comment on the Security posture page in claude.ai by clearing an attestation (the value saved on a control) in an attempt to remove an error message.

**What happened.** Tomasz saw "This attestation may have a comment that couldn't be loaded." on the attestation he wanted to update. A reload changed nothing. He assumed that this attestation was broken and cleared it. The confirmation included the sentence "Clearing also deletes any comment that couldn't be loaded." and he accepted it. The message remained on every attestation.

**Why the assumption failed.** The message is displayed on all attestations, with or without a comment, and for any role, Owners included. It has more than one cause. The page may have failed to load comments for one person, which a reload can fix. Alternatively, a single stored comment may be unloadable. The organization's comments are loaded together, so that one comment produces the message for every member, a reload might not help, and the page never points to the culprit.

**Cost.** The comment is permanently gone, and the attestation, which had been in effect, ended. After a clear, the page does not always provide a way to attest on the control again. The Activity Feed holds an entry for the clear, but that entry gives no hint that a comment was deleted.

**What to do instead.** When the message survives a reload:

1. Leave the attestation uncleared.
2. Contact the Anthropic account team.
3. Ask another member who can attest whether the message shows for them, which helps separate the causes.